Permanent deletion is among the actions that one legal plugin on the Claude marketplace says it can take. Its listing puts the full range this way: "Read, create, update and permanently delete authorized documents, conversations and cases; draft, revise and export agreements." The word "authorized" limits the first group of actions to items for which authorization exists. The plugin making this claim is AI Lawyer.